**Required parameters of an MCP URL mode request**

`mode`, `message` and `url` are all mandatory in a URL mode elicitation request under the Model Context Protocol (MCP), specification 2026-07-28. URL mode is the kind of elicitation that sends a user to an external page. The request MUST set `mode: "url"` and MUST include a `message`. It MUST also include `url`, a string holding the address that the user should navigate to, and that string MUST contain a valid URL.

```json
{
  "method": "elicitation/create",
  "params": {
    "mode": "url",
    "url": "https://mcp.example.com/ui/set_api_key",
    "message": "Please provide your API key to continue."
  }
}
```